No exception, no dropped connection, and still a homework helper saved a cut-off essay outline as complete. Amara, who wrote the Python app on the Claude Messages API, had assumed that a quiet end to the streaming loop meant success.

A stream that ends without an interruption can still be incomplete, and `stop_reason` reports why Claude stopped. Here `final` comes from `stream.get_final_message()` after the loop, and `partial` holds the streamed text:

```python
if final.stop_reason != "end_turn":
    print(f"\n[incomplete: {final.stop_reason}]")
refused = final.stop_reason == "refusal"
reply = "" if refused else partial
```

`"end_turn"` means Claude finished, and any other value marks the reply as incomplete. `"max_tokens"` means the reply hit the length limit, and this code keeps its text. `"refusal"` means Claude declined to respond, so the text is discarded and should be cleared from the student's screen. A value of `None` means the stream ended early and belongs with the interruption handling.